The general counsel of a video game studio will brief the chief executive on a letter accusing the studio of copying artwork. She wants one document covering the claim, the studio's risk, the available moves and a suggested path.

The cease-desist skill in Anthropic's claude-for-legal ip-legal plugin produces a memo titled "C&D Received — Triage" (C&D meaning cease-and-desist). Its sections are the assertion, rights validity, legal basis cited, plausibility assessment, our exposure, options, deadlines and immediate actions. The options run A to F: comply quickly, negotiate, respond firmly, ignore and preserve, pre-empt with a DJ (declaratory judgment) action, and file to cancel or invalidate. Each has a rationale, tradeoffs and a next step. The recommendation names one option, gives two sentences of reasons, and is tagged for counsel's confirmation:

```markdown
**Recommendation:** [A/B/C/D/E/F] — [two sentences why] — `[SME VERIFY: counsel to confirm before executing]`
```